**Half a booking request**

A travel-planning assistant lets Claude call the app's own functions to reserve flights and hotels. One day a response pauses with the flight call fully written and the hotel call cut off in the middle of its arguments. The developer is tempted to patch up the broken JSON and book both right away.

With Resumable Messages, the Claude API beta feature for resuming paused turns, a pause can land inside a client tool call, meaning a call that the application runs itself. An incomplete call must not be parsed or run, so the hotel fragment is left alone.

The finished flight call waits too. While the turn is paused, the app sends each complete `tool_use` block back along with the other complete blocks, and attaches no `tool_result` to it. The calls are run later, once a response arrives whose `stop_reason` is `tool_use`.